**What `ANTHROPIC_AUTH_TOKEN` and `apiKeyHelper` stopped doing in Claude Code**

A Claude Code setup that depended on `ANTHROPIC_AUTH_TOKEN` or `apiKeyHelper` to fill in a proxy authorization header was affected by a release on June 30, 2025. In version 1.0.37, Claude Code took away the option of setting that header through either mechanism. The header in question was `Proxy-Authorization`.